**Stopping other people from triggering Telegram pairing codes**

So that nobody else can trigger pairing codes on a Telegram bot, the Telegram plugin's setup skill has Claude check that the list of allowed senders is complete and then propose locking it. A user with an empty list who hasn't paired is asked to message the bot first and capture their own ID. Anyone missing messages the bot and gets paired before the lock. When the user confirms the list and `pairing` remains active, `/telegram:configure` (in Anthropic's claude-plugins-official repository) directs Claude to volunteer the switch, which is `/telegram:access policy allowlist`.